# Troubleshooting: an unattended Claude Code job hangs on an approval

**Symptom.** A CI pipeline, scheduled job or overnight batch that uses Claude Code stops making progress, because Claude is waiting for someone to approve an action.

**Cause.** The permission mode, the setting that determines what Claude may run without asking, is one that prompts. Manual mode is the clearest case: reads are the only thing it runs unprompted, and everything else asks first. With no human present, the question goes unanswered.

**Fix.** Run the job in Don't ask mode, which is the right choice whenever nobody is around to approve prompts. Two groups of actions still run in it:

- actions that need no approval in Manual mode, such as reading files inside your working directories
- tools that you pre-approved

Whatever falls outside those groups and would otherwise raise a prompt is auto-denied. That denial is the purpose of the mode, since it keeps the pipeline moving instead of leaving it stuck on an approval.

**If the job now skips a needed step.** An action that would prompt and uses a tool you did not pre-approve is denied in Don't ask mode. Pre-approve the tools that the job depends on.

**A fix to avoid.** Bypass permissions mode, the equivalent of the `dangerously-skip-permissions` flag, skips all checks. It should only be run inside an isolated container or virtual machine, so do not switch to it just to silence prompts in any other environment.